December 14, 2026 is the date on which Anthropic's standalone design site shut down. The closed site was claude.ai/design, which had hosted Claude Design as a separate destination. People who want to turn an idea into a visual now reach Claude Design inside their conversations with Claude, and Anthropic's product page points former users of the site to guidance on moving their work.